Nobody in the infrastructure channel remembers tagging Claude much, yet the channel has spend against it. Viktor, the on-call lead, scrolls back and sees that Claude started looking into several bug reports before anyone asked.

Claude Tag labels this kind of work **Proactive** on the analytics page at `claude.ai/analytics/claude-tag`. The category covers work Claude picked up or started on its own, before anyone addressed it. Simply reading the channel costs nothing, but once Claude starts a working session by itself, that session bills to the organization's usage balance under Proactive. Viktor can look at the Proactive share of channel spend for the period he picks, keeping in mind that shares are approximate. If he doesn't want Claude starting work unprompted there, he can turn off the channel's **Respond automatically** setting.